**Q: Isn't it more efficient for my Word-editing Agent Skill to save validation for the very end, once everything else is done?**

Validating right after the edit is the better placement, because the loop then catches errors early. In a Skill that edits an unpacked Word document, the check follows directly on the changes to `word/document.xml`:

```markdown
1. Make your edits to `word/document.xml`
2. **Validate immediately**: `python ooxml/scripts/validate.py unpacked_dir/`
3. If validation fails:
   - Review the error message carefully
   - Fix the issues in the XML
   - Run validation again
```

Here `validate.py` is the example Skill's Python checking script, and `unpacked_dir/` holds the unpacked document. A failure doesn't end the task. It sends Claude through three actions: read the error message carefully, repair the XML, and rerun the same command.